A Mac and Windows fleet manager wants Claude Desktop to stop remembering server passwords. She added the setting to the desktop app's own device management policy, then tried a settings file on disk, and the app still offers to save them.

The key is `disableSshSavedPasswords`, set to the JSON boolean `true`. When it is delivered by MDM, it belongs in Claude Code's policy, not in Claude Desktop's own. That policy is the `com.anthropic.claudecode` domain on macOS or `HKLM\SOFTWARE\Policies\ClaudeCode` on Windows. The same goes for `sshHostAllowlist` and `disableDesktopLocalSessions`. Claude Desktop v3.1623.0 or later reads these keys both there and from server-managed settings in the admin console.

Her file can fail for a second reason. If a computer has both a Claude Code MDM policy and a managed settings file, and the policy sets any policy key, Desktop by default ignores these three keys in the file. She should set them in the policy.